Marisol leads a team whose bot will capture video, shared screens and audio from product demos held over Zoom. While reviewing the startup code, she worries that large frames could crash the process, and she asks which setting guards against that.

The Zoom plugin's `meeting-sdk/linux` skill recommends always using heap memory mode for raw data in the Zoom Meeting SDK for Linux. The reason it gives is to avoid stack overflow with large frames. There is a separate setting for video, share and audio raw data, and all three should be `ZoomSDKRawDataMemoryModeHeap`. They belong to the `InitParam` structure that is passed to `InitSDK`:

```cpp
InitParam init_params;
init_params.rawdataOpts.videoRawDataMemoryMode = ZoomSDKRawDataMemoryModeHeap;
init_params.rawdataOpts.shareRawDataMemoryMode = ZoomSDKRawDataMemoryModeHeap;
init_params.rawdataOpts.audioRawDataMemoryMode = ZoomSDKRawDataMemoryModeHeap;
InitSDK(init_params);
```